**The `description` of the `example_search_users` sample tool**

The `description` field of the sample tool in the Node/TypeScript guide of Anthropic's mcp-builder skill (MCP TypeScript SDK v1) opens by saying what the tool does and does not do, then has four sections. Args lists each parameter's type and meaning, with range and default where they apply. Returns gives the JSON output schema with commented fields. Examples holds "Use when" cases and a "Don't use when" case naming the tool to use instead. Error Handling lists returned messages, such as those for a 429 rate limit or an empty result. Excerpt:

```
Args:
  - limit (number): Maximum results to return, between 1-100 (default: 20)

Error Handling:
  - Returns "Error: Rate limit exceeded" if too many requests (429 status)
  - Returns "No users found matching '<query>'" if search returns empty
```